Expiry happens in two steps for a transcript in an Enterprise Frontier Safeguards (EFS) bucket: the file first becomes a noncurrent version, and that version expires 3 days afterwards. S3 rounds both steps up to the next midnight UTC and cleans up in the background, so files may linger. The first step's length, which also applies to `review-summaries/` unless `ReviewExpiryDays` is shorter, comes from the CloudFormation parameter `TranscriptsExpiryDays`. It runs from 1 to 28 and stays at its default of "28" unless Anthropic names another number.